**Lab notebook (illustrative): preparing to measure a Claude app across effort levels**

*Goal.* Find a cheaper Claude model and effort combination (a "cell") that still clears our minimum eval score, using the Messages API.

*Entry 1.* No probes yet. We first need a noise bar, meaning how far the score moves when nothing changes. Two decisions depend on that number: the margin a cell needs above the floor, and the rule for promoting a cell to incumbent (the configuration to beat). We can rerun the incumbent configuration several times or compute pass@k over results files we already have. We have the files, so pass@k it is.

*Entry 2.* Dropped the idea of running only the lowest and highest effort on each model and interpolating. Effort curves belong to each model family and do not always rise. One measured family scored better at medium than at high, and another measured curve had a knee that the two endpoints could not reveal.

*Entry 3.* The draft harness flips effort midway through a conversation to save setup. Removed that. Changing top-level effort mid-conversation can invalidate all or part of the prompt cache, and that noise would be booked against the effort arm. Each session whose cost we measure keeps one effort value throughout.

*Entry 4.* Costs will look higher than production. The prompt cache is per-model, and top-level effort shapes the rendered prompt, so we cannot count on cells sharing cache. Production will come in below these readings by the cache rate. The choices are to warm every cell before measuring or to annotate the readings. We will not warm, so the cost column is labeled "cache-cold".